**Is `clear_thinking_20251015` safe to use on a thread? I don't set `keep` at all.**

Not as you have it. Omitting `keep` makes the request fail with a 400 once it includes `thread`. Message threads, a Claude API beta that uses the `message-threads-2026-08-12` header to keep conversations on the server, allow a single context editing configuration: `clear_thinking_20251015` with `keep: "all"`. Any other `keep` value is rejected the same way as a missing one.

The other edit, `clear_tool_uses_20250919`, returns a 400 on a thread as well. Your options are to set `keep` to `"all"` explicitly, remove the edit, or send the full conversation without `thread` when you need a form of context editing that threads don't accept.